An engineer building a lecture-review tool for a university needs still pictures of the person speaking rather than a continuous video stream. She is using Zoom's `@zoom/rtms` SDK, which receives meeting media, and wants to know which number picks an image format.

The RTMS SDK quickstart in the partner-built Zoom plugin (anthropics/knowledge-work-plugins) lists three `codec` values for `setVideoParams`: 5 is JPG, 6 is PNG and 7 is H.264. For image frames she chooses 5 or 6; for H.264 video she chooses 7. The `dataOpt` value 3 selects the single active speaker. JPG and PNG are capped at 5 frames per second, so her call could look like this:

```javascript
client.setVideoParams({
  contentType: 3,    // RAW_VIDEO
  codec: 5,          // JPG
  resolution: 2,     // HD (720p)
  fps: 5,
  dataOpt: 3         // Single active speaker
});
```